The advisor tool, which is in beta, pairs an executor model with a second model named in the advisor's `model` field. When the executor is Claude Mythos 5.2, that field accepts two values: `claude-mythos-5-2` or `claude-fable-5-2`. An advisor left on Claude Mythos 5.1 or Claude Fable 5.1 causes a 400 error, so a migration from Claude Mythos 5.1 has to update the advisor's model along with the executor's.